An instruction that tells Claude to install a dependency before running a script has no way to succeed when the Skill containing it is used through the Claude API. Installation during execution is not possible there, and whatever was set up in advance is all that is available. For Agent Skills on the Claude API, this takes the form of two linked rules: no runtime package installation, and pre-configured dependencies only. To learn which packages are present, check the documentation for the code execution tool.